**What accompanies a skills request to Claude**

Running a skill in a Claude API request involves more than listing it. In the Claude Cookbook notebook "Building custom Skills for Claude", published October 15, 2025, the Python request also supplies a tool of type `code_execution_20250825` named `code_execution`, and opts into three betas covering code execution, the Files API and skills. The notebook's DCF valuation example caps output at 4096 tokens through `max_tokens`. These arguments go to the beta messages method, `client.beta.messages.create(...)`, alongside `model`, `container` and `messages`.

```python
max_tokens=4096,
tools=[{"type": "code_execution_20250825", "name": "code_execution"}],
betas=[
    "code-execution-2025-08-25",
    "files-api-2025-04-14",
    "skills-2025-10-02",
],
```